**Orchestration mode example: where do I launch it from?**

Launch it from the directory where you want the agents to do their work. The example is a single Python file for the Claude API in which `claude-opus-5-6` can fan a task out to parallel subagents. To have it review a repository, change into the repository's root and pass the task as an argument:

```bash
python orchestration_mode.py "Review this repository for flaky tests and propose fixes."
```

Choose that directory with care. The example's bash tool runs model-written commands on your machine without a sandbox, so use a location and environment that you are comfortable exposing.